**What `skills.store` does to older releases**

`skills.store` moves skills into a bucket for self-hosted Claude Managed Agents, and it has a lasting effect on the database. Once your servers have run with the setting, releases 0.18.0 and earlier don't start on that database, so a return to them is blocked. Leave it out of your configuration during the upgrade to 0.20.0, and add it only when you're certain that you'll stay on that release.